Half a JSON object won't parse. A developer building a tabletop-RPG campaign generator in Java learns this after switching on streaming and trying to build a `Quest` object from each piece of Claude's reply.

Structured outputs, Claude's feature for JSON replies that fit a schema, does work with streaming, but the response arrives spread across stream events and has to be accumulated in full before deserialization. The Claude Java SDK provides `MessageAccumulator` for this. It collects the JSON strings from the stream as events come in. After accumulation is complete, calling `MessageAccumulator.message(Class<T>)` with the target class, here `Quest.class`, converts the accumulated `Message` into a `StructuredMessage`. That object deserializes the JSON into the Java class automatically, so the generator needs no string-joining or parsing code of its own. `Quest` must be a top-level or `static` nested class.